The output template of the `design-handoff` skill, in the design plugin of Anthropic's GitHub repository anthropics/knowledge-work-plugins, is a Markdown document that starts with this heading:

```markdown
## Handoff Spec: [Feature/Screen Name]
```

Nine sections follow: Overview, Layout, Design Tokens Used, Components, States and Interactions, Responsive Behavior, Edge Cases, Animation / Motion and Accessibility Notes. The tokens table has the columns token, value and usage. Components lists component, variant, props and notes. States and Interactions lists element, state and behavior, and Animation / Motion lists element, trigger, animation, duration and easing.